# Restrictive values that any scope can set in Claude Code

Claude Code reads settings from several scopes: user (`~/.claude/settings.json`), shared project (`.claude/settings.json`), project local (`.claude/settings.local.json`) and managed settings, which an organization deploys. Managed settings normally sit above the rest. A few keys break that order. Their values restrict a session, and Claude Code honors the restrictive value from a scope that otherwise couldn't override the managed one.

The broadest of these exceptions accept the restrictive value from any scope at all. `disableClaudeAiConnectors: true` holds even when a managed source sets `false`. So does `disableRemoteControl: true`, in Claude Code v2.1.339 or later.

Two permission keys follow the same pattern. A `true` for `permissions.blockReadsOutsideWorkingDirectories` beats a managed `false` from v2.1.257 on, and a `true` for `permissions.blockWritesOutsideWorkingDirectories` does so from v2.1.314 on.

The Artifact tool has two off switches. Claude Code v2.1.242 or later honors `enableArtifact: false` and also `disableArtifact: true` from any scope, even when a managed source sets `enableArtifact` to `true`. Once either is set, nothing turns the Artifact tool back on.

`maxEffortLevel` is a cap, so for this key the stricter value is the lower one. Claude Code v2.1.267 or later applies the lowest cap found in any scope, the `--settings` flag included, even when the managed settings that it applies allow a higher cap.

In each case, the direction of the value matters: the exception covers `true` for the disable and block keys, `false` for `enableArtifact`, and a lower cap for `maxEffortLevel`.